`AskUserQuestion` is the tool through which `/claude-api build-eval` asks its last question: how to keep the eval it built for a Claude app. Three options are offered.

1. **Commit the eval (Recommended)**: runner, inputs, grader and `.claude/hillclimb/<flow>/` minus `traces/`.
2. **Commit the eval and transcripts**: the same files plus `traces/`.
3. **Don't commit**: for a one-off eval that the user doesn't plan to rerun.

The workflow then carries out whichever option the user picks.